An administrator designed a config file for his team's agents in which zero means "no limit" for every numeric field. He passed zero for both turns and spending, and the agent refused to start.

The two caps in the Claude Agent SDK read `0` differently. For the turn cap, `maxTurns` in TypeScript or `max_turns` in Python, `0` runs the session without a turn limit, exactly as if the option were unset. For the spend cap, `maxBudgetUsd` or `max_budget_usd`, the CLI rejects `0` as an invalid amount at startup, and the session never runs. Since both caps are off when unset, his loader should omit the budget option whenever the config file says zero. Passing zero through for turns is valid, but it removes the turn limit.